**Our users keep seeing a notice in Claude Desktop that the configuration uses a deprecated field. Can I switch it off while we plan the cleanup?**

Yes, mostly. In Claude Desktop on 3P (third-party mode), set the boolean managed-configuration key `disableConfigDeprecationWarnings` to true. The app labels it "Hide configuration deprecation warnings", and it has been available since version 1.40609.0. It hides the in-app warning that your configuration uses a deprecated field.

```json
{ "disableConfigDeprecationWarnings": true }
```

One message still gets through: a final reminder appears in the 24 hours before the cut-off, even with this key on. Expect users to see that reminder if the deprecated field is still in your configuration on the last day.